**Q: I wrote "be as concise as possible" in my Claude Fable 5 prompt. Fewest words wins, right?**

Readability matters more than word count, so aim the instruction there. Start by fixing the order of the response:

```text
Lead with the outcome. Your first sentence after finishing should answer "what happened" or "what did you find": the thing the user would ask for if they said "just give me the TLDR." Supporting detail and reasoning come after. Being readable and being concise are different things, and readability matters more.
```

Then tell Claude Fable 5 how to get shorter. It should be selective, dropping details that don't change what the reader would do next. It should not squeeze the writing into fragments, abbreviations, jargon, or arrow chains like A → B → fails.